Does moving from the Claude API to a cloud provider mean giving up a live summary of Claude's reasoning? On the AWS side, Amazon Bedrock, Amazon Bedrock (bedrock-runtime) and Claude Platform on AWS all list the capability as stable. On Google Cloud, it is stable for Claude Models in both the Anthropic managed and the Google managed offerings. Microsoft Foundry has the same status, as does the Claude API itself. The capability is streaming thinking summaries, requested with `"display": "summarized"` in the `thinking` field on a supported model.